Multiple bundles in Claude Tag let admins grant Claude access by capability and compose it per Slack channel. A bundle is a named set of connectors and other access. With separate `data-readonly`, `github-write`, and `monitoring` bundles, `#platform-eng` gets all three, `#gtm-analytics` gets only `data-readonly`, and `#incidents` gets `monitoring` plus `github-write`. Each credential is defined once, so rotating a Datadog key means editing one bundle without touching the others.